Each Claude application at T. Rowe Price meets three conditions, according to the announcement that the investment firm and Anthropic made on September 10, 2026. It is owned by the business. It is governed by the firm's standards for responsible use. And it is built so that human judgment and accountability stay at the center of client outcomes.